Anthropic's Marketing plugin works with ten MCP servers, the integrations that link it to outside tools. They are Slack, Canva, Figma, HubSpot, Amplitude, Notion, Ahrefs, Similarweb, Klaviyo and Supermetrics. The plugin's README directs anyone who sees unfamiliar placeholders, or who needs to check which tools are connected, to the file CONNECTORS.md.